**After a long disconnect, can I cap how much backlog an MCP push stream sends me, the way polling does?**

Not at the protocol level, and SEP-3415 (the MCP Events extension, created 2026-10-05, Final) names this as a known gap. A push client that reconnects with a stale cursor, its saved resume position, may receive a large backlog burst on the stream. Poll has `maxEvents` and `hasMore` to bound results, but push has no equivalent. The SEP leaves the burst to TCP backpressure and server-side pacing. It also notes that a credit-based flow control extension could be added without breaking the existing protocol if high-throughput use cases need one. Check the current MCP specification for changes after finalization.